When a CI run finishes or a monitoring alert fires after you have left your desk, Claude Code can still hear about it and respond, provided an MCP server pushes the event into your running session. That kind of MCP server is called a channel, a research preview feature. Chat messages and webhooks can be forwarded the same way. A closed session receives nothing, so anyone who wants Claude listening around the clock keeps it running in a persistent terminal or as a background process.